Dana manages devices for a game developer. She gave one connector different settings per operating system and hit two problems: on Macs some launch arguments went missing, and an older Linux laptop tried to use a Windows path.

Both follow from how `platformOverrides` works in a `managedMcpServers` entry for Claude Desktop on 3P. That key holds values for particular operating systems. Each value under it replaces the entry's whole value on that system, and nothing is merged. Dana had listed only the one argument that differed for macOS (`darwin`), so she must write the `args` list there in full.

The Linux laptop runs a Claude Desktop version from before `platformOverrides` existed. Such a version uses the entry's own values on every device. The safe order is to update macOS and Linux devices first and only then move their paths under `platformOverrides`.